Listing a child organization's connectors requires a key created for all of the parent organization's linked organizations, with the `read:org_audit` or `read:compliance_org_data` scope. The child's UUID or `org_`-prefixed ID goes in `organization_id` on List Connectors, in the beta Claude Connectors API (Claude Enterprise only). Expect 400 for a value that is neither form. Expect 404 if the target is not a child of the key's parent or lacks the Connectors API, or if any other key names an organization besides its own. The parameter is mandatory for keys that have no organization of their own.